**Worked example: a promo reorder in StockPilot**

The `forecasting` skill in the StockPilot workshop (Code with Claude 2026) includes an example task: "Reorder SKU-0091 for next month's promo."

**Choosing the path.** The skill sends a forecast to a forecaster subagent, its Path B, whenever one of four triggers applies: a horizon over 14 days, `is_seasonal` equal to 1, `promo_next_month` equal to 1 or a promo mentioned in the task, or a visible trend break in recent sales. Here `promo_next_month=1` and the horizon is 30, so Path B applies.

**Estimating the lift.** According to the skill, promos are the most common cause of under-ordering, and a rolling mean alone is not enough because it reflects pre-promo demand. The preferred evidence is the uplift from a comparable promo on the same SKU in the last 12 months. Without such an analog, the subagent should set `flags: ["promo_uplift_uncertain"]` and a confidence well under 0.6. In the example it returns:

```json
{"forecast_qty": 2100, "confidence": 0.41, "method": "baseline_mean_no_comparable_promo", "flags": ["promo_uplift_uncertain"]}
```

**Acting on the result.** The agent feeds `{forecast_qty, confidence, flags}` into the reorder-policy skill without discarding confidence or flags, which the forecasting skill calls part of the contract. Reorder-policy escalates instead of auto-ordering when `confidence < 0.6`. Since 0.41 is below that threshold, no purchase order is created. The agent escalates via notify-templates with the flags, recommends about 2,100 as the baseline, and notes that the uplift could be 2-3× and needs a human call.

**The mistake to avoid.** The skill warns against describing a lift in prose ("could be ~3×") while the returned `forecast_qty` is still the un-lifted baseline mean. Its instruction is to anchor the number, not just the narrative.